A bike-share company's maintenance scheduler needs to tell apart what its agent reports: some items are text, some are requests to act, and some of those requests are waiting on a decision. The developer was planning to inspect each item's fields by hand.

The C# SDK for Claude Managed Agents (beta) gives every stream event a typed payload. Iterate over the open stream with `await foreach` and `Enumerate()`, then switch on the type of `e.Value`. For a tool call, `e.EvaluatedPermission?.Raw()` returns the permission as a string, such as `"allow"`, `"ask"` or `"deny"`:

```csharp
using var stream = await client.Beta.Sessions.Events.WithRawResponse.StreamStreaming(session.ID);
await foreach (var e in stream.Enumerate())
{
    string? permission = e.EvaluatedPermission?.Raw();
    switch (e.Value)
    {
        case BetaManagedAgentsAgentToolUseEvent call when permission == "ask":
            Console.WriteLine($"{call.Name} awaits approval");
            break;
    }
}
```

A real handler answers each `"ask"` call with a confirmation event.